# How to supply context to Claude Cowork: practices from HubSpot

These steps draw on what three HubSpot leaders said about Claude Cowork in a Claude customer Q&A.

**1. Find where the same work is scattered.** Kathie Lui, Product Manager for Central AI, faced what she called connector sprawl during the Cowork rollout. Requests for new tool integrations arrived through ServiceNow and Asana, questions came in Slack, approvals lived in Google Sheets, and the security review team needed coordination. For her, Cowork was the first tool able to sit on top of all the others.

**2. Keep shared knowledge in one place.** The team of Sejal Parikh, Staff Product Manager, maintains a team-level context repository containing customer insights, decisions, data analysis, RFCs and key Slack threads. Any teammate or any agent can draw on it instead of repeating the research.

**3. Hand heavy lifting to parallel agents.** Parikh advised running agents in parallel, since doing so saves time and keeps one's own context window clean.

**4. Share what works.** Parikh's largest change of outlook was treating skills, the reusable workflows for repeatable tasks, as team property. A workflow that saves her 30 minutes a day is probably one the whole team needs, so skills are shared for anyone on the team to use.

**5. Pair raw materials with a clear ask.** For an enablement roadmap, Maggie Flinn, Lead Program Manager, specified quarterly goals, monthly milestones and a focus on user engagement across HubSpot's AI tools, then added context on team structure, adoption data and governance needs. Cowork returned a six-pillar roadmap with phased goals for the full year and deliverables on timelines, progressing from foundation to scale to optimization. Flinn said this structural thinking saves the most time.